Four ways of writing prompts for Claude each get their own lesson on Claude Academy: being clear and direct, being specific, using XML tags for structure, and providing examples. A learner who wants to study these approaches should open the course "Building with the Claude API" and go to its third module, which carries the title "Prompt engineering techniques".